**Matching a Task to Velocity for Shopify: A Guide**

Velocity for Shopify is a plugin in the Claude marketplace that manages sales reps, teams, customer ownership and commissions in Velocity, the Shopify app, for a Shopify store. Its listing names specific jobs it is used for. The situations below pair a common need with the matching job.

**A rep joins the brand, or a rep's record has to change.** The plugin adds new reps and updates existing ones.

**A rep needs to get into the Rep Portal.** Giving reps Rep Portal access is one of the plugin's listed uses.

**An account needs an owner.** Both customers and companies can be assigned to reps through the plugin, which relates to the area the listing calls customer ownership.

**The brand wants a commission program in place.** The plugin is used to set up commission programs.

**Someone has a question about commissions.** The plugin finds commissions in three ways, and the question decides which one fits:

| The question concerns | Find commissions by |
|---|---|
| One salesperson | Rep |
| One sale | Order |
| A period of time | Date range |

The first four situations involve adding or changing something in Velocity, while the last is a lookup. A manager bringing on a new hire might use several of the jobs together: adding the rep, granting Rep Portal access, and assigning customers and companies to that rep.